**Q: Formula for the seasonal factor in inventory-planner?**

When a year or more of sales history is available (its threshold is at least 400 days), the inventory-planner skill in Anthropic's Small Business plugin compares the upcoming planning window with the same calendar window last year, either per item or per category:

```
seasonal_factor = units_sold(same window, last year) ÷ units_sold(trailing 28d, last year)
```

The resulting factor is applied in two places. It scales the sizing velocity, which is the 28-day sales rate used to size the order, and it scales the stockout velocity when projecting into the season. Factors above 3x or below 0.3x are shown to the owner instead of being applied silently.